Most organizations have two routes for getting design systems out of standalone Claude Design and into Claude, matching how projects move: individually, by each design system's own owner, or all together, by an organization owner. Organizations with the HIPAA-ready configuration have just one route. There, an Owner or Primary Owner must run the organization-wide option, which is called "Move everything."